**Three identifiers on an `anthropic_beta_memory` resource, compared**

The `anthropic_beta_memory` resource of the Anthropic Terraform provider, which is in public beta, manages a memory: a text document at a path inside a memory store. Three IDs appear on the resource, and each has its own prefix.

| Field | Prefix | Kind | What it identifies |
|---|---|---|---|
| `memory_store_id` | `memstore_...` | Required argument | The store to create the memory in |
| `id` | `mem_...` | Read-only | The memory itself |
| `memory_version_id` | `memver_...` | Read-only | The version holding the current content |

Of the three, only `memory_store_id` is supplied in the configuration. It cannot be updated in place, so changing it makes Terraform destroy the resource and create it again.

The `id` is the memory's unique identifier and the value to pass when retrieving, updating or deleting the memory. It stays the same when the memory's path changes.

The `memory_version_id` answers a narrower question: which memory version holds the content right now. Memory versions have no flag that marks the latest one, so the way to find it is to compare version IDs with this field.

Importing an existing memory into Terraform uses the first two identifiers together. The import ID is the memory store ID and the memory ID joined by a slash, with the store first:

```shell
terraform import anthropic_beta_memory.example_beta_memory '<memory_store_id>/<memory_id>'
```

Neither the path nor the version ID is part of that string.